Claude Tag acts between Claude and a host covered by a Bundle credential. Claude runs a command such as `curl` against the host over HTTPS. Claude Tag lets the request through and attaches the stored secret, or an access token that it obtains with the secret, and it doesn't give the secret to Claude. One exception applies: the service's responses are read by Claude, so a service that repeats the secret reveals it. Credentials are managed through the Claude Tag API, a beta for Claude Enterprise organizations only.